**Troubleshooting: single sign-on or groups treated as settings of one linked Claude organization**

*Symptom.* An organization owner in Claude Enterprise plans to set up single sign-on for that one organization, and assumes that groups belong to it as well. A colleague who runs the company's Claude API work plans a second single sign-on setup.

*Cause.* Both plans skip a layer. A company with Claude Enterprise normally also has a parent organization. The parent holds linked organizations, which can be Claude Enterprise organizations or Claude Console organizations (the kind for building with the Claude API). A Console organization then holds workspaces inside it.

*What belongs to the parent:*

- Single sign-on, which is set up there for all linked organizations.
- Certain features, such as the Compliance API, which are turned on one time and then apply to every linked organization.
- Groups, which connect Claude Enterprise members to custom roles.

*What belongs to the Claude Enterprise organization:*

- Its members, chats, projects, and files. This kind of organization exists for using Claude apps such as claude.ai.
- One organization role per member. Primary owner, organization owner, and user are examples.
- Its own setup and day-to-day management, which happen in Organization settings at claude.ai/admin-settings.

*Resolution.* Replace the two single sign-on plans with one, made at the parent. When a member needs a custom role, think in terms of a group, and remember that the group belongs to the parent. That member's organization role, such as user, is a separate matter, and it remains a single role within the Claude Enterprise organization.